The evidence for a checkout failure is scattered. Diego, a backend developer, has a failing test in the repository, a jump in errors in the monitoring tool, and an explanation of the cause that he just worked out with Claude Code. He wants all three in one place for his colleagues.

Anthropic uses a case like this to illustrate artifacts, the live, shareable web pages it announced for Claude Code on June 18, 2026. In its example, a single incident page can bring together the failing test and the function behind it from the code, the error spike from a connected monitoring tool, and the root-cause reasoning from the session just run. The combination is possible because Claude Code builds an artifact from the session's full context, meaning the codebase, connectors and conversation. Diego asks for the page, and Claude Code assembles it from those existing materials.